# Worked example: three requests to a Claude Code job on Amazon Bedrock

A team runs Claude Code GitLab CI/CD (beta) with the Amazon Bedrock job example. This excerpt leaves out the `id_tokens:` and `before_script` blocks, which handle installation and AWS credentials:

```yaml
claude-bedrock:
  stage: ai
  image: node:24-alpine3.21
  rules:
    - if: '$CI_PIPELINE_SOURCE == "web"'
  script:
    - /bin/gitlab-mcp-server || true
    - >
      claude
      -p "Task: ${AI_FLOW_INPUT:-'Implement the requested changes and open an MR'}"
      --permission-mode acceptEdits
      --allowedTools "Bash Read Edit Write mcp__gitlab"
      --debug
  variables:
    AWS_REGION: "us-west-2"
    CLAUDE_CODE_USE_BEDROCK: "1"
```

The script first tries to start a GitLab MCP server, then calls `claude` with `AI_FLOW_INPUT` as the task, falling back to the default text. As written, the rule matches pipelines whose source is `web`. To respond to comments, the team adjusts the rules and sets up the optional listener, which calls the pipeline trigger API with variables like `AI_FLOW_INPUT` and `AI_FLOW_CONTEXT` when a comment contains `@claude`.

On an issue, a developer posts `@claude implement this feature based on the issue description`. After analyzing the issue and the codebase, Claude puts its changes in a branch and opens a merge request (MR) for review.

During discussion of an MR, a reviewer writes `@claude suggest a concrete approach to cache the results of this API call`. The MR is updated with Claude's proposed changes and code that adds appropriate caching.

Later someone comments `@claude fix the TypeError in the user dashboard component`, a request that works on issues and MRs alike. Claude tracks down the bug, fixes it, and updates the branch or opens a new MR.